**Claude Code with an MCP App server**

Claude Code remains compatible with an MCP server after an MCP App (interactive UI attached to a tool) has been added, and it acts as a text-only client. For the quickstart server with its `roll_dice` tool, this command still shows `quickstart` as connected:

```bash
claude mcp list
```

A prompt run with `claude -p` still calls the tool and reports the rolls. The one thing Claude Code won't do is render the UI; displaying it takes a host that supports MCP Apps.